**Before I change anything, can I list which resources still name a `v1alpha1` sandbox as their owner? We're finishing the Agent Sandbox `v1beta1` move for self-hosted Claude Managed Agents on GKE.**

Yes. Run this in each environment's namespace:

```bash
kubectl -n cma get pvc,secrets,pods,services -o jsonpath='{range .items[?(@.metadata.ownerReferences[0].apiVersion=="agents.x-k8s.io/v1alpha1")]}{.kind}/{.metadata.name} {end}'
```

Then apply a JSON patch to each result, with `$object` set to the printed kind and name:

```bash
kubectl -n cma patch "$object" --type=json -p '[{"op":"replace","path":"/metadata/ownerReferences/0/apiVersion","value":"agents.x-k8s.io/v1beta1"}]'
```

Updating these owner references keeps deleted sandboxes from leaving volumes and Secrets behind. If an admission policy refuses the Secret edits, omit `secrets,` from the list. After that, whenever a sandbox from before the move is deleted, delete the Secrets whose names start with `<sandbox-name>-nonce`, or its session can't get a new sandbox.